The unified Claude experience lets users create Cowork scheduled tasks, and the Compliance API covers them. Their cloud runs come back in the remote session list, which is available only to Claude Enterprise organizations and requires the `read:compliance_user_data` scope on a Compliance Access Key. Coverage lasts while the sessions exist. Once a user deletes such a task, the sessions that its runs started are deleted as well and cannot be recovered through the Compliance API.